**Keeping the chat usable during a long eval**

An eval of a Claude-powered app may last anywhere from minutes to hours, and the user should not have to sit through it. Handing the run to a subagent is not the fix. During an interactive `/claude-api hillclimb` session (the iterative loop of changing the app and re-scoring it), the main session starts the runner command directly, stays available while it works, and is notified on exit. The mechanism is a single `Bash` call that sets `run_in_background: true`.